**Q: All the public links to our team's Claude artifacts died at once, except one. What could cause that?**

On Team and Enterprise plans, this pattern fits an owner turning off External sharing, the setting that allows the "Anyone with the link" option. While it's off, those links stop working, and they work again when it's turned back on. An artifact that an owner has allowed individually is exempt, which would explain the link that still opens. Owners can also act in the other direction and remove outside access to individual artifacts. If "Anyone with the link" is grayed out in your Share menu, ask an Owner or Primary Owner about the setting.